No request is needed to get an invoice by email on a Claude Pro, Max, or Ultra plan that was bought on the web. Each time the subscriber is charged, Anthropic sends the invoice automatically, and it goes to the billing email address. A subscriber who wants an older invoice can open that inbox and search the subject lines for "Your receipt from Anthropic."